**After a rejected plugin upload, is anything left behind?**

Nothing needs cleaning up: when the server refuses a new plugin or a new version for violating an upload rule, neither is stored. The Claude Enterprise Plugins API signals this with a `400` whose `message` is the guide to the cause, since it has no `error_code`. That message might be incomplete, so a corrected upload can fail for a second reason. Other server checks can also turn away a fully compliant upload. One violation uses a different status: a request body above 200 MB produces `413` and `request_too_large`.